**Q: If I put our database key on each Claude API user profile, Anthropic will reject duplicates for me, right?**

It won't enforce that. The field for your key is `external_user_details.reference_id`, your platform's own reference for the entity, such as the key of the end-user's row in your database. It holds 1 to 255 characters. Anthropic neither interprets the value nor enforces that it is unique, so any duplicate check has to happen in your own code before you call `POST /v1/user_profiles`.

```json
{
  "external_user_details": { "reference_id": "users_90417" }
}
```

Under the legacy `user-profiles-2026-03-24` and `user-profiles-2026-08-18` beta headers, `external_user_details` isn't accepted and the top-level `external_id` is used instead.